**Read-only mounts and derived files in Claude Managed Agents**

In Claude Managed Agents (beta, header `managed-agents-2026-04-01`), a mounted file is a file uploaded through the Files API and attached to a session, so that it appears under `/mnt/session/uploads/` in the sandbox. What the agent receives is a read-only copy. It can read the contents, but it has no way to alter the original upload, and any changed version must go to a new path inside the sandbox.

Data-cleaning work shows the consequence clearly. The agent can work with CSV (`.csv`), JSON (`.json`), XML (`.xml`) and YAML (`.yaml`) files, and the rule holds for each of them. Suppose a publisher mounts `/mnt/session/uploads/catalog.xml` and wants malformed dates repaired. An instruction to fix the file in place cannot be carried out. A workable instruction asks the agent to read the catalog and write a corrected one as a new file.

The destination decides how the developer gets it back. A file written to `/mnt/session/outputs/`, for example `/mnt/session/outputs/catalog.xml`, becomes available through the Files API, scoped to the session. In Python, with `client` as the SDK client and `session` as the session object, the developer finds it like this:

```python
files = client.beta.files.list(
    scope_id=session.id,
    betas=["managed-agents-2026-04-01"],
)
for file in files:
    print(file.id, file.filename)
```

The `scope_id` filter requires the beta header, which is why the call passes it explicitly. Output files are listed shortly after the agent finishes writing them, at times a few seconds after the session goes idle, so a missing file calls for another list request after a short delay. Amazon Bedrock differs from this description, because sessions there get files without the Files API.